**Safeguard false positives in coding work**

A developer submits a perfectly legitimate programming task to Claude Fable 5.1, and the request is refused. Claude Fable 5.1 operates with safety classifiers, and a harmless coding request can sometimes set them off by mistake. Such an event is a safeguard false positive. In the Claude API response it is visible in the field that records why the model stopped, which reads `stop_reason: "refusal"`.